An accountant named Rafael uploaded a spreadsheet through the Claude API last week, then lost his local copy. He tries to pull it back down and receives an HTTP 400 response in place of his file.

The request he sent was the Download File call of the Claude Files API:

```
GET /v1/files/{file_id}/content
```

The response carried `error_code: "file_not_downloadable"`. That code appears when the file has `downloadable: false`. Only files generated by a tool, such as the code execution tool, can be downloaded, and Rafael's spreadsheet was something he uploaded himself rather than tool output. He will need to find the original somewhere else. The download endpoint is for output such as a file that the code execution tool produces.